**Calls stop because of payment information**

Some Claude API failures concern the account's billing or payment information. Someone with access to those details should review them in AWS Marketplace when the application runs on Claude Platform on AWS, and in the Claude Console otherwise. You can recognize this situation by the response: HTTP status 402 with the error type `billing_error`.